**Which Apple Health tools does athletedata expose to Claude?**

The athletedata plugin's listing in the Claude marketplace shows seven tools with the `apple_health_` prefix:

```
apple_health_get_body_composition
apple_health_get_hrv
apple_health_get_resting_hr
apple_health_get_run_stream
apple_health_get_sleep
apple_health_get_vo2max
apple_health_get_workouts
```

All seven are named as "get" tools. Their names point to body composition, HRV (heart rate variability), resting heart rate, run streams, sleep, VO2max and workouts. Apple Health is one of the apps that athletedata connects so Claude can answer training questions from a user's own numbers.